# How to Create and Test a First Hookify Rule

The hookify plugin, one of Anthropic's plugins under `plugins` in the claude-plugins-official repository, makes custom hooks that stop or flag unwanted behaviors. A rule can come from a direct instruction or from patterns hookify finds in the conversation.

**Step 1: State the rule.** Give the `/hookify` command a plain description:

```bash
/hookify Warn me when I use rm -rf commands
```

Hookify analyzes the request and writes `.claude/hookify.warn-rm.local.md`. Rule files sit in the `.claude/` directory and are named `hookify.<name>.local.md`.

**Step 2: Try it at once.** There is nothing to restart, because a new rule applies from the very next tool use. Ask Claude to run a command that should trigger it:

```
Run rm -rf /tmp/test
```

The warning message should appear immediately.

**Step 3: Look for rules you have not put into words.** Run the command with nothing after it:

```
/hookify
```

Without arguments, hookify reviews the recent conversation for behaviors you corrected or were frustrated by.

**Step 4: Manage the rules you have.** Three helper commands cover upkeep:

- `/hookify:list` shows every rule.
- `/hookify:configure` opens an interactive interface for enabling or disabling existing rules.
- `/hookify:help` displays help.

Switching a rule on or off also works without a restart, the same as creating one.